Work worth keeping should stay off the build-output branch of the re:Invent 2025 long-horizon coding agent demo, because a reset removes the local copy and the remote copy alike. The reset is a Makefile target:

```bash
make reset
```

In the riv2025-long-horizon-coding-agent-demo repository, the branch it removes serves only to receive the output of whichever build is current. That throwaway branch is named `agent-runtime`.